Aisha, a bioinformatics researcher, is puzzled. Claude Code warns about deletion on a long command that contains no `rm` at all. The permission prompt gives this reason:

```text
Dangerous rm operation not ruled out — the shell may read this command differently than it was parsed
```

The reason means the shell may read the command differently than Claude Code did. A removal could therefore sit in a part that went unchecked, even when no `rm` is present.

Her labmate works in auto mode and got a denial instead. In `auto` or `bypassPermissions` mode, a denial with this sentence comes from the same check:

```text
This command could not be checked for dangerous rm operations: the shell may read it differently than it was parsed.
```

Claude Code handles such a command as a critical-path removal, like an `rm` aimed at the root or home directory. Aisha should read the command before approving it.